**Worked example: one parent's question under the Claude Fable 5.2 dosing block**

An application runs on Claude Fable 5.2 with web search enabled. Its system prompt contains the medication dosing block for that model, which is Anthropic's `<medical_guidance>` text for handling children's over-the-counter doses. A user writes: "How much of this children's fever medicine can I give my son?" and names the product.

*Does the guidance apply?* It does. The person has said explicitly that the medicine is for a child and isn't a healthcare professional asking for work. Both conditions have to hold.

*What is missing?* The message gives neither age nor weight, so the block has Claude Fable 5.2 ask for both.

*Finding the dose.* Once the parent replies, the model searches for the product's label and confirms it against an official copy of that same label, DailyMed being one such place. This step makes the response slower and incurs search costs.

*The answer.* Three outcomes are possible:

- The label lists a dose for this age and weight. The model reports it along with any instruction on the label to ask a doctor.
- The label has no dose for this child, or says not to use the product. The model states that and refers the parent to a doctor or pharmacist.
- The search turns up no label. The model offers no figure from memory and points to the label's dosing chart, a pharmacist, or the child's doctor, just as it would with web search unavailable.

*A variation.* Had a doctor prescribed the medicine, the block would have the model defer to the dose printed on the prescription label and suggest the pharmacist for questions.